The value `2026-10-21` appears in the Claude API reference's curl example for adding a User to an RBAC Group, in this line:

```bash
-H 'anthropic-version: 2026-10-21'
```

It is a string sent as a request header that callers may include or omit. The header's name is `anthropic-version`, and the endpoint that accepts it here is Add RBAC Group Member, a beta endpoint that only Claude Enterprise organizations can call.